**Q: My Claude Managed Agents agent is heading the wrong way mid-run. How do I correct it?**

You have two options, depending on whether it needs to stop. To steer, send a `user.message` event while the session is running. The agent may pick it up at the next turn boundary, so the change is not necessarily immediate.

To interrupt and redirect, send `user.interrupt`, which stops the agent mid-execution, and then send a `user.message` with the new direction.